**For `mouse_move` in the Claude Messages API's `computer` toolset, the position is x first and then y, counted from the top left. Correct?**

Correct. The `coordinate` field of `ComputerMouseMoveInput`, the input type for `mouse_move`, is an array of numbers given as (x, y). The first number, x, is pixels from the left edge, and the second, y, is pixels from the top edge. The array holds exactly two numbers, since its `minItems` and `maxItems` are both 2. This input moves the cursor to a point 640 pixels from the left edge and 360 pixels from the top edge:

```json
{ "coordinate": [640, 360] }
```